**Are both Claude Sonnet 3.5 snapshots gone, or only the June 2024 one? I thought the October build was spared.**

The October build was not spared. Anthropic's deprecation announcement on August 13, 2025 named both model IDs, `claude-3-5-sonnet-20240620` and `claude-3-5-sonnet-20241022`, and gave them the same retirement date: October 28, 2025. On that day the Claude Sonnet 3.5 models were retired, and all requests to them began returning an error.

The migration target that Anthropic recommended in the deprecation notice was Claude Sonnet 4.5, for improved performance and capabilities. Its model ID is:

```
claude-sonnet-4-5-20250929
```